A tool missing from Claude's list may only be waiting to load. When a session offers `ToolSearch`, tools for a portfolio platform or an analytics platform can stay hidden until a search by that system's name brings them in. For that reason Claude is instructed to run the name search for each system a review reads that isn't already listed, and to use any system whose tools are listed or returned. Without `ToolSearch`, the list already holds every tool available. This connection check belongs to the portfolio-rebalance-review skill, part of Anthropic's Claude for Financial Advisors plugin.